With launch day approaching, an engineering manager worries that a wave of new users could run into her AI provider's limits on request volume. She also wants to know what kind of support other companies have had while building on the same provider.

n8n's experience with the Claude Platform gives one example. The company was developing its AI Workflow Builder, a chat interface that turns a user's description into an n8n workflow. According to the Claude customer case study on n8n, help came in two forms. Claude's documentation helped the team with specifics such as prompt caching. Anthropic's team also reviewed n8n's implementation to ensure the launch went smoothly from a rate-limiting perspective. The first iteration of the builder took roughly two months from concept to production.